The maintainer of a Tier 1 MCP SDK for Java learns that a new specification revision, just released as Current, retires a feature her library exposes. She considers a line in the release notes and nothing more.

SEP-2596 (created 2026-04-17, Final) requires more of Tier 1 SDKs, a level defined in the Model Context Protocol's SDK Tiering System, SEP-1730. Once the deprecating revision is Current, they MUST mark the matching API surface deprecated in their next release, using the language's native mechanism. Examples are `@Deprecated` in Java, `[Obsolete]` in .NET, `@deprecated` JSDoc in TypeScript, and the `Deprecated:` doc convention in Go. Where the mechanism permits, the marker references the deprecation SEP and the earliest removal date.

Her next release therefore needs `@Deprecated` on that API. SEP-2596 records the accepted design, and the current specification governs later changes.